Marta leads engineering at a logistics company. Her team keeps a wiki table that says who should sign off on which kind of pull request, and people forget to check it. She wants the requirement written down in the repository itself.

Claude Approvals is built for this. In it, an organization decides who has to approve a pull request by writing rules in a policy file, which lives at `.claude/approvals.yml`. Marta would turn each row of her table into a rule in that file. A rule can decide from the files the pull request changes, from details of the pull request such as its number of changed lines, or from a classifier's answer to a question about the change.

Before starting, she should check her organization's plan. Claude Approvals is in public beta, and it is available to organizations on Team and Enterprise plans.